**Q: Setting up a fresh laptop for a Managed Agents async-tools experiment. Must I paste a key into the constructor, and what else is on the checklist?**

The checklist for Claude Managed Agents (beta, header `managed-agents-2026-04-01`) has three items when you build a client for async tools, the feature that lets a custom tool run in the background while you message the agent:

- The latest version of the SDK.
- A credential that the SDK can find, such as your CLI sign-in.
- An agent environment.

With those in place, nothing is pasted into the code. The Python program builds its client with no arguments and relies on the credential that the SDK finds:

```python
from anthropic import Anthropic

client = Anthropic()
```

From there you create the agent, create a session for it with async tools turned on, and read the session's events.